**How to work through a Claude Academy course at your own pace**

1. **Treat the listed duration as a planning aid.** A Claude Academy course marked 4 hours has no time requirement. What counts is working through the lessons and passing the quizzes, so a faster finish earns the same completion badge.

2. **Set the video speed.** In the video player, open the gear menu and choose a playback speed.

3. **Read when that works better.** Look under the player for a transcript. Some lesson videos have one and others don't.

4. **Check what is available in your language.** If you are taking Claude 101 or AI Fluency: Framework and foundations, most videos come dubbed in German, French, Japanese, and Korean. In nearly all other cases the audio is English, and that includes Spanish and Chinese pages. A transcript, where the video has one, is usually translated, so a Spanish-speaking learner can often follow the text while the English video plays.

5. **Report broken code and continue.** When a lesson's code sample won't run, perhaps because it uses a deprecated flag, open the support messenger in the corner of the page. Send three things: the course, the lesson, and the sample itself. The content team receives the report, and nothing requires you to hold off on finishing the course until a correction ships.